**Q: My MCP client is cross-platform. I closed the server's stdin, waited, and it's still running. Can I send SIGTERM on every OS?**

A: Not on Windows, where POSIX signals are not available. Under the stdio transport of the Model Context Protocol (MCP), specification version 2026-07-28, forced termination uses whatever mechanism suits the operating system. On POSIX systems it typically escalates from `SIGTERM` to `SIGKILL`. On Windows, a client can use `TerminateProcess` or Job Objects. Your timing is right: force applies after the client has closed the server's input stream and the server has failed to exit within a reasonable time.